**Code review: a new Claude Code skill with angle brackets in its name**

The change adds a skill in `.claude/skills/release-notes`, and its frontmatter contains this line:

```yaml
name: <release-notes>
```

**Comment 1: the value will be refused.** Claude Code doesn't allow `<` or `>` in a skill or command name. It also rejects names with hidden, direction-changing or blank-like characters, and names longer than 256 characters. With this line merged, Claude Code will show the startup notice "skill or command name refused", which means an item either didn't load or loaded without its `name` field.

**Comment 2: the failure is partial.** The directory name `release-notes` breaks none of those rules, and only the frontmatter value is at fault. The skill therefore still loads. However, the `/` menu won't display the `name` value, and typing that value won't invoke the skill. The debug log records this case as `<name value> is not shown for <skill>`.

**Comment 3: requested change.** Edit the `name:` line to drop the brackets:

```yaml
name: release-notes
```

Had the refused characters been in a folder or file name, the fix would be to rename the folder or file. An overlong name would need shortening to 256 characters or fewer.

**Comment 4: testing.** Restart the session after the edit, unless the file sits in a directory that Claude Code watches for changes.

**Comment 5: plugin skills.** This fix applies because the skill is ours. When the refused name belongs to a skill from a plugin you didn't write, ask the plugin's author to rename it.